# Comparing Scopes for Zoom Contact Center Logs, Messages and Notes

Zoom Contact Center has separate API endpoints for logs, message history, inbox messages and notes. The Zoom plugin for Claude, kept in `anthropics/knowledge-work-plugins`, includes a reference of granular OAuth scopes (the scope strings listed per endpoint), and its entries for these records compare as follows.

| Record | Scope for listing | Other operations |
|---|---|---|
| Voice call logs | `contact_center:read:voice_call_log:admin` or `contact_center:read:voice_call_log:master` | None listed |
| SMS logs | `contact_center:read:sms_log:admin` or `contact_center:read:sms_log:master` | None listed |
| Message history | `contact_center:read:messaging:admin` | Send a message: `contact_center:write:messaging:admin` |
| Work item or email message history | `contact_center:read:engagement_log:admin` | None listed |
| Inbox messages, for an account or one inbox | `contact_center:read:inbox_messages:admin` | Delete several: `contact_center:delete:inbox_messages:admin`; delete one: `contact_center:delete:inbox_message:admin` |
| Notes and engagement notes | `contact_center:read:list_notes:admin` | Get one: `contact_center:read:note:admin`; update: `contact_center:update:note` |

Suffixes vary down the table. Voice call logs and SMS logs are each listed twice, once ending in `:admin` and once in `:master`. The scope for updating a note has no `:admin` ending at all.

Resource names group the endpoints in ways their titles do not reveal. Reading message history and sending a message share `messaging` and differ by action, while email and work item histories both sit under `engagement_log`. For inbox messages, a final letter separates two delete scopes: the plural form removes multiple messages and the singular form removes one.